**Best-effort delivery of Claude OpenTelemetry spans**

"Best effort" describes how OpenTelemetry spans for Claude API requests are delivered, and it is one of two reasons not to treat them as a complete record of usage. The other lies with the caller, who can turn off the sampled flag in the request's `traceparent` header and so leave that request's spans out. The Usage and Cost Analytics API also counts requests that have no spans.